**Hey all, I pulled our Claude Code managed settings config and the mode says `organization`. What does that actually mean for our developers, and where do those settings come from?**

It means everyone gets the same thing. In `organization` mode, every member of your organization receives the organization settings, and those are set in claude.ai. The other possible value is `rbac_groups`, in which a member's settings come from the first RBAC Group in `rbac_group_order` that they belong to. You read the mode from the `mode.type` value returned by `GET /v1/organizations/claude_code/managed_settings/configuration`, part of the Claude Code Managed Settings API, which is in beta for Claude Enterprise organizations.